Getting a new app into the menu of a Cardputer-Adv that runs the Cardputer Buddy bundle (from Anthropic's cwc-makers plugin) takes two actions: place the file in `buddy/device/apps/` and push it to the device. The entry shows up the next time the device boots. This works because each `.py` file in `/flash/apps/` becomes a menu item through a boot-time scan, which is performed by the launcher, `main.py`.